World Wide Technology (WWT), a privately held global technology solutions provider, uses one group of engineers for two jobs. They moved to agentic coding with Claude in February 2026, meaning Claude carries a coding task through many steps instead of suggesting one line at a time. Those same engineers now harden the prototypes that business teams build in Claude for company-wide use. Anthropic's case study of WWT credits this arrangement with letting a tool that starts with one team reach everyone who needs it.